**Q: My Mac already has `openssl` in Terminal, so I can use that to test our HTTPS servers for the Claude Desktop older-servers change, right?**

Not the built-in one. On macOS the built-in `openssl` is LibreSSL, which can give wrong results, so install OpenSSL first. The HTTPS check, used for Claude for Government and Claude Desktop on third-party (3P), needs a Bash terminal that passes this test:

```bash
openssl version
```

The output must start with `OpenSSL` and show version 3 or later. Confirm that in the same terminal where you plan to run the server check. If a teammate runs the check on Windows, they should use Git Bash or Windows Subsystem for Linux (WSL), with the same version requirement.